**Evaluating `compact-2026-09-04`**

`compact-2026-09-04` is the Claude API's on-demand compaction beta. Under preserved thinking, where thinking blocks are bound to the history before them, it supplies an append-only form for keep-tail compaction (summary plus verbatim recent turns) and background compaction (summary swapped in later). Treat it as one more scheme to measure. Its before number is the eval run of the unchanged harness with `drop_block`, which removes mismatched thinking and is set in the eval runner's configuration, never in production code.